`total_input_tokens` for a Claude API request with prompt caching is the sum of three fields:

```text
total_input_tokens = cache_read_input_tokens + cache_creation_input_tokens + input_tokens
```

The addition is needed because `input_tokens` covers only what follows the last cache breakpoint, which is typically much less than the whole input. With a 200k-token cached document and a 50-token user question, the API reports `input_tokens: 50`, although the request's full input comes to 200,050 tokens.